**The SMART discovery endpoint: `/.well-known/smart-configuration`**

`GET /.well-known/smart-configuration` is the discovery endpoint at which SMART on FHIR servers must publish their authorization configuration. The `smart-auth.md` reference in the fhir-developer skill of Anthropic's Claude for Healthcare plugin gives this example JSON response, which lists the OAuth 2.0 endpoints, the client authentication methods, the supported scopes and the server's capabilities:

```json
{
  "authorization_endpoint": "https://auth.example.org/authorize",
  "token_endpoint": "https://auth.example.org/token",
  "token_endpoint_auth_methods_supported": ["client_secret_basic", "private_key_jwt"],
  "scopes_supported": ["openid", "fhirUser", "launch", "launch/patient",
                       "patient/*.rs", "user/*.cruds", "offline_access"],
  "capabilities": ["launch-ehr", "launch-standalone", "client-public",
                   "client-confidential-symmetric", "permission-v2", "sso-openid-connect"]
}
```